An in-house litigation counsel has a call with the general counsel (GC) tomorrow about one lawsuit. She also wants to know which of her other cases have gone quiet, and she still has to ask several outside firms for their weekly updates.

The `litigation-legal` plugin in Anthropic's Claude for Legal repository (anthropics/claude-for-legal) has an agent for each job. Matter Briefing produces a deep briefing on one matter, ready for a GC or outside counsel call. Portfolio Status reports risk distribution, upcoming deadlines and stale matters. Outside Counsel Status generates weekly status-request drafts across the active portfolio.

```
/litigation-legal:matter-briefing
/litigation-legal:portfolio-status
/litigation-legal:oc-status
```

Like every output from the Claude for Legal plugins, these are drafts for attorney review, so she checks the status requests before any of them goes out.